**`claude_security_scan_project_asset_updated` (Claude Compliance API)**

`claude_security_scan_project_asset_updated` is an activity type in the Claude Compliance API feed, returned by `GET /v1/compliance/activities` as a `ClaudeSecurityScanProjectAssetUpdated` object. It records that a repository's scan settings, such as its branch or directories, were changed in a Claude Security scan project. Four fields are required: `actor`, `asset_id`, `scan_project_id` and `workspace_id`. The `scan_project_id` value identifies the scan project that the repository belongs to and looks like "spj_...".